User profiles, which let Anthropic separate each end customer's Claude traffic, are set up according to the cloud platform when you reach Claude through one. The cloud platform determines two things: which organization holds your user profiles, and how you send their `uprof_` IDs on requests. Find out how both work on your cloud platform before you create your first user profile.